Checking whether a research idea already has precedent keeps a scientist from repeating work that exists. FutureHouse built a novelty-assessment agent for this check, and according to FutureHouse's Skarlinski it puts the emphasis on recall, looking across fields to establish whether a hypothesis is truly novel. The agent once went by "Has Anyone" and was later renamed Owl.